**Filling in a budget sheet for a Claude API workload on Claude Opus 4.8**

Suppose a monthly job sends 10 million input tokens to Claude Opus 4.8 and receives 2 million output tokens. The sheet needs three entries: cost, model identifier and support horizon.

**Cost.** Prices are quoted per MTok, meaning per million tokens. Claude Opus 4.8 charges $5 / MTok for input and $25 / MTok for output, so the job costs $50 + $50 = $100. The Batch API takes 50% off both input and output, which brings the total to $50. Prompt caching adds its own rates: on Claude Opus 4.8 a cache read is $0.50 / MTok, a 5-minute cache write is $6.25 / MTok and a 1-hour cache write is $10 / MTok. Cache read prices differ by model, so that figure can't be carried over to another row. The full price list, with batch discounts and prompt caching rates included, is the Pricing page at https://platform.claude.com/docs/en/about-claude/pricing.

**Identifier.** On the Claude API the model ID is `claude-opus-4-8`; on Amazon Bedrock it is `anthropic.claude-opus-4-8`. Anyone unsure how IDs relate to aliases and pinned snapshots can read "Model IDs and versioning" at https://platform.claude.com/docs/en/about-claude/models/model-ids-and-versions.

**Support horizon.** Claude Opus 4.8 is a legacy model that is still active, with retirement not sooner than May 28, 2027, and Claude Opus 5.6 is the suggested migration target. To confirm that a model on the sheet is still supported and to see its retirement commitment, the budget owner consults https://platform.claude.com/docs/en/about-claude/model-deprecations, the Model deprecations page, which tracks lifecycle status across all Claude models.